**Q: Script tags for Zoom Client View over CDN?**

The web quick start in the Zoom plugin's `build-zoom-meeting-sdk-app` skill (anthropics/knowledge-work-plugins) loads version 3.1.6 of the Zoom Meeting SDK. Five vendor scripts come first, namely react, react-dom, redux, redux-thunk and lodash, all from `https://source.zoom.us/3.1.6/lib/vendor/`. The SDK file itself follows them:

```html
<script src="https://source.zoom.us/3.1.6/lib/vendor/react.min.js"></script>
<script src="https://source.zoom.us/3.1.6/lib/vendor/react-dom.min.js"></script>
<script src="https://source.zoom.us/3.1.6/lib/vendor/redux.min.js"></script>
<script src="https://source.zoom.us/3.1.6/lib/vendor/redux-thunk.min.js"></script>
<script src="https://source.zoom.us/3.1.6/lib/vendor/lodash.min.js"></script>
<script src="https://source.zoom.us/3.1.6/zoom-meeting-3.1.6.min.js"></script>
```

This CDN build provides the global `ZoomMtg` object for Client View, the full-page Zoom UI. For `ZoomMtgEmbedded` (Component View), the skill says to use npm instead.